An operations lead at a logistics firm has a habit she would like to drop. Whenever the AI agent sends a bad value to the firm's internal scheduling tool, she digs the reason out of the server log and pastes it into the chat so the agent can try again.

Her team's Model Context Protocol (MCP) server can deliver that reason itself. Under MCP proposal SEP-1303 (created 2025-08-05, status Final), a validation failure goes back as a Tool Execution Error: a tool result marked `"isError": true`, with the explanation in its `content`. Such a result is visible to the model, which can read the message and correct its own next `tools/call`. A Protocol Error, the standard JSON-RPC `error` response, is caught by the client and does not reach the model.

SEP-1303 is preserved as the design that was accepted, and the current MCP specification governs present requirements.